**`workspace` blocks and `height_pt` on the Word path**

A `workspace` block in `differentiation.json` is student writing space. On the Word path of the `k12-lesson-differentiation` skill, it renders as open whitespace sized by grade automatically. Lower grades get much more room, K–5 prose answers get ruled lines, and math work space stays open for drawing. The optional `height_pt` field is set only when a task needs more than the default: 130–150 for full written explanations and exit tickets, and 90–110 for short extension questions.

```
{type: workspace, size: small|med|large, height_pt?}
```